**What API does our gateway need to speak so Claude Code can use it?**

I'm the platform engineer putting an LLM gateway between our developers and the model provider. Is there one required API for Claude Code, or do I get a choice?

You get a choice of three, and the gateway has to offer Claude Code clients at least one of them:

- Anthropic Messages
- Amazon Bedrock InvokeModel
- Google Cloud's Agent Platform rawPredict (Agent Platform is Google Cloud's Claude endpoint, previously called Vertex AI)

Implementing a single format is enough to meet the requirement. Each format has its own environment variables that select it in Claude Code, its own endpoints, and its own list of headers or body fields that the gateway must pass along without modification.